# `SubagentStop` and Claude Code's internal agents

`SubagentStop` isn't limited to subagents that Claude spawns for a task. Claude Code runs internal agents for some of its own features, such as prompt suggestions and `/btw` side questions, and the event fires when one of those finishes too. In those events, `agent_type` is the agent name the session itself runs as, such as one set with `--agent` or the `agent` setting. When the session runs without one, `agent_type` is an empty string.